**Calling an OAuth-protected MCP server without storing a secret**

When an agent in Claude Managed Agents on the Claude API has to reach an MCP server that OAuth protects, it can make the call under its own identity, leaving you with no secret to keep. The beta feature that provides this is workload authorization grants, which belong to agent identity. You must request access before using them, at claude.com/form/workload-authorization-grants.